Checking vendor charges takes Priya, a restaurant's purchasing lead, three separate passes. The invoices are in a folder on her laptop, the bills arrive in Gmail, and current prices are on each vendor's website. She has been feeding Claude one piece at a time and stitching the answers together herself.

The Claude desktop app lets a single task draw on local files, connectors and the web together. Connectors, which link Claude to tools like email, already work everywhere, and so does uploading. In the desktop app they combine with Claude's ability to view, edit and save files directly on the computer.

With her Vendors folder added from the message box and Gmail connected, Priya can send one prompt: "Compare the invoices in my Vendors folder against the bills in Gmail, then check each vendor's website for current pricing."